**Q: Got a `taskId` back from an MCP server. How often do I check it, and when do I stop?**

With the MCP Tasks extension, you check a task by calling `tasks/get` with the `taskId` that the server returned. For timing, respect the task's `pollIntervalMs` value, the polling interval that the server suggests when it creates the task.

Keep polling until the status is terminal, which means `completed`, `failed`, or `cancelled`. After that the state does not change. `working` means that you continue. `input_required` isn't terminal either: answer the server's `inputRequests` through `tasks/update`, then go on polling. A `completed` task carries its output in `result`, and a `failed` one carries its JSON-RPC error in `error`.